A developer wants an optional capability officially recognized by the Model Context Protocol (MCP), but he does not want every client and server forced to adopt it as part of the core. The route that fits is the Extensions Track, a proposal type introduced by SEP-2133, the Final MCP extensions proposal created 2025-01-21. He writes a SEP, MCP's formal proposal document, in the main MCP repository at `https://github.com/modelcontextprotocol/modelcontextprotocol/`, following the standard SEP guidelines. Review and acceptance work the same way as for a Standards Track SEP, but the type marks the proposal as an extension instead of a core protocol addition. His SEP must also name the Working Group and the Extension Maintainers who will be responsible for it. SEP-2133 preserves the accepted design, and current requirements live in the current specification.